**Q: I heard that Claude did Spotify's entire Java gRPC overhaul with no humans involved. Did it?**

Not entirely. According to Anthropic's case study on Spotify's use of the Claude Agent SDK, Claude automated a majority of the implementation, and engineers only had to review. The project was a tech standardization effort enforcing explicit context propagation for all Java gRPC services throughout Spotify. It was a complex, breaking change that in many cases would have taken several hours and deep gRPC knowledge to implement per service. The case study offers it as an example of projects that Spotify's platform teams were starting to take on after previously finding them too costly and complex.